Claude Fable 5, Claude Opus 4.8, and dynamic workflows were the tools behind a month of code migrations at Anthropic. According to Anthropic's July 16, 2026 article "How Anthropic runs large-scale code migrations with Claude Code," individual developers at the company had used them in the preceding month to migrate 10 code packages. Those packages consisted of tens to hundreds of thousands of lines of code.